**How many issuers do several EKS clusters need?**

A team running three EKS clusters that call the Claude API through Workload Identity Federation with projected service-account tokens registers three federation issuers, one per cluster. Every cluster has its own OIDC issuer, whose URL appears in its tokens as the `iss` claim. That string must be reproduced exactly in the registered `issuer_url`. The AWS CLI prints a cluster's value:

```bash
aws eks describe-cluster \
  --name <cluster-name> \
  --query "cluster.identity.oidc.issuer" \
  --output text
```